From 25% to 60% and then to 85%: those are the scores one investment bank recorded on its internal accuracy benchmark. CEO Ori Eldarov attributed the first jump solely to adopting the Claude Agent SDK, "just from switching a few lines of code," and cautioned that 60% combines complex qualitative and quantitative rubrics rather than counting passes and failures. The remaining gain came from better prompting and better Model Context Protocol (MCP) design. Anthropic's case study reports these figures for OffDeal and its agent Archie.